Tool calls within a session run one after another by default on the `ant` CLI worker for self-hosted Claude Managed Agents (beta). To let several run at once, raise `--max-concurrent-calls` above its default of `1`; concurrency then follows the rules that apply in the SDK. For no limit at all, use the value `-1`. The example below works because the poller runs sessions in process, with no `--on-work` script that would cause it to ignore the flag.

```bash
ant beta:worker poll --max-concurrent-calls 3
```